Users who are blocked from a Zoom app during a company-wide deployment are a reason to look at the Marketplace policies of the account admin. That check is the recommended step for this situation in the enterprise app deployment guide of the Zoom plugin, a Claude plugin for planning, building and debugging Zoom integrations, stored at `partner-built/zoom-plugin` in the anthropics/knowledge-work-plugins GitHub repository.